At an insurance brokerage, a business unit leader chairs a working group drawn from IT, finance and claims. The group discusses its AI project at length, but it is never clear which questions the group should resolve together and which calls are the leader's alone to make before the next stage starts.

Anthropic and Accenture's guide "Deploying AI from pilot to production" separates the two. It covers seven considerations for moving enterprise AI into production, and each one ends with two things. The first is a set of "work out" questions for the cross-functional team, meaning a group like this one with members from several departments. The second is the ownership decisions that a CIO or business leader makes before the program advances. The working group takes the questions, and the leader makes the ownership decisions.